`/usr/local/bin/cma-with-egress` is a sandbox image's copy of `image-build/with-egress.sh` from the self-hosted Claude Managed Agents release archive. If your server runs an egress gateway, this script points a session's tools at it. It has to run before the worker starts, which happens in one of two ways. Either the image runs the archive's `kubernetes/sandbox/worker.sh`, which invokes it, or you place it ahead of the worker's command:

```bash
cma-with-egress cma-with-repositories ant beta:worker run ...
```